**Someone told me a nonprofit called Brian Impact Foundation went from a couple hundred fellowship candidates to around twenty thousand after adopting Claude. That sounds huge. Is it accurate?**

Those numbers match what Anthropic reports. Its customer case study says Brian Impact Foundation, working with Claude, reviewed over 20,000 fellowship candidates in one year, compared with 200 the previous year. That is 100 times more candidates. According to the same case study, the increase allowed the team to consider a much larger pool of innovators and to create a more equitable process for identifying fellowship candidates.